Custom parsing or streaming code needs an HTTP response whose body hasn't been consumed. The Anthropic TypeScript SDK can provide the underlying `fetch()` `Response` in that state, at the moment the headers of a successful response come in. This works for most SDK methods, namely those returning a promise of type `APIPromise`. The call to chain on is `.asResponse()`:

```typescript
const response = await client.messages
  .create({
    max_tokens: 1024,
    messages: [{ role: "user", content: "Hello, Claude" }],
    model: "claude-opus-5-6"
  })
  .asResponse();
console.log(response.statusText);
```